**What a streamed thinking summary gives an application**

A streamed thinking summary lets an application built on the Claude API show progress while a supported model, such as Claude Opus 5.5, is still reasoning. The application streams the response, displays the summary of Claude's thinking as it arrives, and displays the answer afterward. Writing the summary has no charge, but the full thinking behind it is billed as output tokens. In a stream, `output_tokens_details`, which holds the `thinking_tokens` count, arrives only in the final `message_delta` event.